The latest version of an Agent Skill is the most recently uploaded one, and it is what a Claude API request runs when `version` is omitted. That behavior suits development and testing, where teams use the latest version to validate changes before promoting them to production. It is the wrong choice for production itself, which should pin each Skill to a specific version so that new uploads do not alter live agents.